Before an html-plan page is written out, its blocks are parsed by the very parsers that the browser will run, and the structure of its claim tree is examined too. If an error turns up, no output file is written. A warning is softer: it concerns a budget for word count or phone width, and the author either fixes it or accepts it deliberately. These checks in the html-plan plugin (GitHub repository anthropics/claude-plugins-community) are performed by the packer script, `pack.mjs`.